Pressing Escape once may leave Claude's question on screen when Claude Code is in vim mode. That first press moves the input to NORMAL mode or discards a partly typed vim command, and the question is cancelled by a further Escape in NORMAL mode. This happens in the question's `Other` row, the text field for a typed answer. Outside screen reader mode, that row begins in INSERT mode every time it gains focus.